Update Session (`POST /v1/sessions/{session_id}`), a beta Managed Agents endpoint of the Claude API, returns a `BetaManagedAgentsSession` object with HTTP status 200. Anthropic's example response contains these top-level fields: `id`, `agent`, `archived_at`, `async_tools`, `budget`, `created_at`, `environment_id`, `metadata`, `outcome_evaluations`, `resources`, `stats`, `status`, `title`, `type`, `updated_at`, `usage`, `vault_ids` and `deployment_id`. In that example, `type` has the value `"session"`.